**Why the image is built from `claude_agent_sdk/`**

Because the container image needs the `research_agent/` and `utils/` directories, its build context has to be `claude_agent_sdk/` rather than `hosting/`. In the Claude Cookbook's Python hosting notebook of May 22, 2026, you therefore run `docker build -f hosting/Dockerfile -t research-agent .` from `claude_agent_sdk/`. The result bundles the agent with the Claude Agent SDK and the Claude Code CLI, which the SDK drives behind the scenes, as defined in `hosting/Dockerfile`.